A `tool_addition` block does two jobs in the Claude Messages API's beta mid-conversation tool changes, on supported models such as `claude-opus-5-6`. It surfaces a tool that was declared in `tools` with `defer_loading: true` and so withheld at the start, and it re-offers a tool that an earlier `tool_removal` block withdrew. Tools declared without `defer_loading: true` need no such block, since they are offered from the first turn. A beta header (`inline-tools-2026-09-15` or `mid-conversation-tool-changes-2026-07-01`) is required.

```json
{
  "role": "system",
  "content": [
    {
      "type": "tool_addition",
      "tool": {"type": "tool_reference", "name": "get_weather"}
    }
  ]
}
```